A materials researcher succeeded with an approach that earlier papers had said would not work, and she wonders whether to mention those papers in her write-up. The invention-intake skill of the ip-legal plugin, in Anthropic's claude-for-legal repository, counts this in her favor. Its obviousness screen lists teaching away as a green flag (✓): prior art expected the opposite result or said the approach wouldn't work. A second green flag is an unexpected result, where the combination produces something that a person of ordinary skill in the art (POSA) would not have predicted. A third is long-felt need, where the problem was known and attempts to solve it had failed. Her disclosure should describe those earlier expectations. A green flag remains a screening signal, since the skill tells Claude never to conclude non-obviousness.